**Security considerations for claude-code-security-review**

The claude-code-security-review GitHub Action is not hardened against prompt injection attacks, and its README says it should only be used to review trusted pull requests. As a safeguard, the README recommends configuring the repository with GitHub's "Require approval for all external contributors" option. With that setting, workflows run only after a maintainer has reviewed the PR.